Workarounds mentioned in a user interview are "unmet needs in disguise," so they get flagged during analysis. Alongside that, each interview's observations are sorted into what the participant does (behaviors) and what the participant thinks or feels (attitudes), with context noted: when, where, with whom and how often. Claude receives these instructions from synthesize-research, a skill in the product-management plugin that Anthropic hosts in the GitHub repository anthropics/knowledge-work-plugins.